Kwame writes an agent host for a sports statistics site. One partner's tool now answers with a plain number and another with a list of players, and his code discards both replies because it expects key-value data.

His host is a Model Context Protocol (MCP) client, and proposal SEP-2106 (Final, created 2026-01-06) describes the update in two steps. First, accept any JSON value in `structuredContent`, the machine-readable field of a tool result: objects, arrays, and primitives such as `"string"`, `42`, `true` or `null`. Second, validate that value against the tool's `outputSchema` if one is present.

For the player list, the tool definition might contain:

```json
{
  "outputSchema": {
    "type": "array",
    "items": { "type": "object", "required": ["id", "name"] }
  }
}
```

Kwame's hard-coded object check goes away, and the declared schema decides whether the reply is valid.